**Q: We're on `claude-sonnet-5-5`. Going to Claude Sonnet 5.6 is a minor version bump, so I just swap the ID, yes?**

Changing the ID to `claude-sonnet-5-6` on the Claude API is only the first step. Moving Messages API code from Claude Sonnet 5.5 brings two major changes. Claude Sonnet 5.6 doesn't let you disable thinking, the reasoning that the model does before answering. It also returns errors by default for edits to earlier turns, so when you send thinking blocks back, keep everything before them unchanged.

A third change concerns effort, the request parameter that controls how much the model thinks. Its default drops from `high` on Claude Sonnet 5.5 to `medium` on Claude Sonnet 5.6, which affects requests that never set it. The price per token is the same on both models.